Stopped installs and installs that share a cluster or host still belong in an audit of a Claude Enterprise MCP tunnel's certificate authorities (CAs). Each one is addressed individually: a Docker Compose install through the deployment directory that belongs to it, and a Helm install through its particular name and cluster context. An added host relies on its first host's CA. The fingerprints printed this way form the list of CAs in use.